Adopting a new Claude API version in an application that uses an Anthropic client SDK starts with the SDK dependency. Each major release line of a client SDK sends one API version by default. A team planning a move to `2026-10-21`, or to any other new API version, therefore upgrades to a new major version of its client SDK, since the major version is what the default API version is tied to.